A custodian keeps records of accounts and of the people or entities who own them, and it offers no household object that could be looked up. Systems of that kind get their own instructions in Anthropic's Claude for Financial Advisors plugin, a set of skills written as plain instructions in Markdown and JSON. Those instructions sit in the GitHub repository anthropics/claude-for-financial-advisors, in the file `partials/rules/account-only-systems.md`.